Before announcing that other agencies' accounts no longer work on the office network, an IT specialist wants proof. He has no account in another agency's Claude for Government tenant to test with.

He doesn't need one. A tenant restriction is an allowlist that the proxy injects in the `Anthropic-Allowed-Tenant-Ids` header, so he can make his own tenant the excluded one:

1. Temporarily set the proxy's allowlist to a tenant ID the agency does not own. Any validly formatted ID works, such as `umb_00000000-0000-4000-8000-000000000000`.
2. Sign in to the agency's own tenant from a browser that routes through the proxy.

The refusal page **This account isn't permitted from this network** should appear. In the same configuration, a direct API request should return HTTP 403 with the error code `tenant_restriction_violation`. Both results confirm the block before a broad rollout.